**If I delete a credential from a Claude Tag Bundle, that kills the key at the outside service too, right?**

No. Delete Bundle Credential, in the beta organization API, does not revoke the secret at the service, so revoking it there is a separate step. What the call removes is the credential and the access to hosts that it gave:

```
DELETE /v1/organizations/claude_tag/bundles/{bundle_id}/credentials/{credential_id}
```

The effect isn't necessarily instant, as Claude Tag stops sending the credential within about a minute. A deletion also cannot be undone.